**Which tools a workflow's agents can use**

The tools available to agents inside a Claude Code dynamic workflow come from the session that launched it. Whatever allowlist you configured in the Agent SDK passes down to every subagent the orchestration script spawns, so a verifier agent that must search source files needs tools like `Read` and `Grep` on that session list. In the Python Agent SDK (0.2.90 or later for workflows), the list is the `allowed_tools` field of `ClaudeAgentOptions`. The spawned subagents operate in the `acceptEdits` permission mode.